**How to find the endpoints for a channel, its permissions and its videos in the Zoom Video Management API**

These steps use the endpoint inventory in the Zoom plugin, a partner-built Claude plugin in Anthropic's knowledge-work-plugins repository. Names in parentheses are operation IDs, the labels that identify each method and path pair.

1. **List or create channels.** One path serves both jobs. GET `/video_management/channels` lists channels (`listVideoChannels`), and POST to the same path creates a channel (`createChannel`).

2. **Handle channel permissions.** All four permission operations share a single path and differ only by method:

```
GET    /video_management/channels/{channelId}/permissions   listChannelPermissions
POST   /video_management/channels/{channelId}/permissions   createChannelPermissions
PATCH  /video_management/channels/{channelId}/permissions   updateChannelPermissions
DELETE /video_management/channels/{channelId}/permissions   DeleteChannelPermissions
```

3. **Manage the channel's videos.** At `/video_management/channels/{channelId}/videos`, POST adds videos (`AddChannelVideos`), GET lists them (`ListChannelVideos`) and DELETE deletes them (`DeleteChannelVideos`).

4. **Manage a playlist's videos, if the integration uses playlists.** The same three methods apply at `/video_management/playlists/{playlistId}/videos`: POST is `AddPlaylistVideos`, GET is `ListPlaylistVideos` and DELETE is `DeletePlaylistVideos`.

5. **Check scopes before implementing.** The plugin's inventory warns that Zoom defines scope names per operation and frequently uses granular ones. The exact scopes are on the Zoom API Hub page for each operation, so an integration that calls `createChannel`, `createChannelPermissions` and `AddChannelVideos` has three operation pages to check.

Copy operation IDs exactly, since their capitalization varies: `listChannelPermissions` begins in lowercase and `DeleteChannelPermissions` in uppercase.